Three pointers arrive with every shared-screen image in Rafael's streaming encoder, and he has to decide how many bytes to copy from each one. He suspects that they are not all the same length.

He is right. The screen share capture example in the partner-built Zoom plugin, in Anthropic's knowledge-work-plugins repository, states that raw share frames from the Zoom Meeting SDK for Windows are in YUV I420 format. The Y plane carries luminance and is width * height bytes. The U and V planes carry chrominance, and each is (width/2) * (height/2) bytes.

```cpp
unsigned int width = data->GetStreamWidth();
unsigned int height = data->GetStreamHeight();
unsigned int ySize = width * height;
unsigned int uvSize = (width / 2) * (height / 2);
```

Here `data` is the `YUVRawDataI420*` passed to `onRawDataFrameReceived`. Rafael copies `ySize` bytes from `GetYBuffer()`, then `uvSize` bytes from `GetUBuffer()` and another `uvSize` bytes from `GetVBuffer()`.